If a registry connector is unable to apply one of a query's filters, the sub-agent says so in that query's note. The filters in question are the condition or intervention, the statuses, the phases and the date range found in `advanced_query`, and the number of results requested equals the group's cap, meaning how many the group keeps. This is how the Clinical Trial Forecast skill from anthropics/life-sciences has a sub-agent run a registry search through an allowed connector's search tool.